Some Claude Code preferences belong to a user and apply across every project, not to one repository. Such user-wide preferences, or global defaults, go in `~/.claude/CLAUDE.md`, which is separate from the `./CLAUDE.md` file at a project's root. This placement is the recommendation of claude-md-improver, a skill for auditing and improving CLAUDE.md files in the CLAUDE.md Management plugin of Anthropic's claude-plugins-official repository.